Halfway through a rollback, the person who runs a greenhouse-monitoring agent on an ARM machine has copied the encryption key into the old `.env` and stopped the old stack. Some stored secrets are still unencrypted, and he is wondering whether to write a script that rewrites them.

Self-hosted Claude Managed Agents on Docker Compose has a `reseal` command for this. The step is needed because a server that has a key can't use unencrypted secrets. Run it with the new release, from the new Compose directory:

```bash
docker compose up --build -d cma-server
docker compose exec cma-server sh -ec '
  case "$(uname -m)" in x86_64) plat=linux_amd64 ;; aarch64) plat=linux_arm64 ;; esac
  exec "/opt/cma-server/bin/$plat/cma-server" reseal -config /etc/cma-server/config.yaml'
```

The first command starts the server. The second picks the binary's directory from the architecture: `$plat` becomes `linux_amd64` on x86_64 and `linux_arm64` on aarch64. Afterward, redeploy the old release.